"Anthropic does not warrant provider content is accurate, complete, or error-free," and responsibility for product descriptions and product content rests with providers. Four actions commit a customer to terms: purchasing, deploying, accessing, or using the product. The terms in question are the provider's terms of service plus those of any applicable open source software licenses bundled with the product. These conditions appear on the Claude Marketplace listing for Legora, the Claude-powered legal work platform.